A model being covered by your Anthropic terms for zero data retention (ZDR) doesn't guarantee that it is part of AWS's ZDR program on Amazon Bedrock. To find out, query each model other than Claude Fable before you touch the retention mode. If `allowed_modes` in the response includes `none`, the account can use that model with ZDR; if not, leave the mode alone and contact the Anthropic account team. AWS's data retention guide lists this request, available on `bedrock-mantle` alone, as "Check a model's effective mode and allowed modes".